**Q: I'm scripting the setup for a service account in our Claude API organization, and I'd like to start from the account itself. Can I attach it to workspaces, see which ones it has and take one away without going through each workspace?**

You can, using the `workspaces` subpath of the service account:

```
POST   /v1/organizations/service_accounts/{service_account_id}/workspaces
GET    /v1/organizations/service_accounts/{service_account_id}/workspaces
DELETE /v1/organizations/service_accounts/{service_account_id}/workspaces/{workspace_id}
```

`POST` is Add Workspace To Service Account, and `GET` on the same path is List Workspaces For Service Account. Removal (Remove Workspace From Service Account) uses `DELETE` with the workspace's ID added to the end of the path.

Your script has to authenticate with an OAuth access token scoped to `org:admin`, from `ant auth login --scope org:admin` or a workload identity federation rule. Admin API keys are not accepted for these endpoints.